**Troubleshooting: memory stores and agent settings across Claude Managed Agents environments**

*Context: Claude Managed Agents (beta), running the same agent in a cloud environment (Anthropic runs the sandbox) and in a self-hosted sandbox (your worker program runs the bash and file tools on your machines).*

**Symptom: you can't find where to set the model or prompt on the self-hosted environment.**
No such setting belongs there. The model, the prompt, and the tools are configured on the agent, and one agent definition serves both kinds of environment. Edit the agent instead.

**Symptom: the prompt mentions `/mnt/memory/`, and you expect to rewrite that path.**
Leave it as it is. Memory stores show up at `/mnt/memory/` in both cases. Only the delivery differs: Anthropic mounts them in a cloud environment, and in a self-hosted sandbox they are downloaded to that directory and synced by the worker.

**Symptom: a self-hosted session has no usable memory store.**
Check the platform first. On Claude Platform on AWS and on Claude Models on Google Cloud (Anthropic managed), only sessions in a cloud environment can use memory stores. On the Claude API, look at the worker, since syncing is its responsibility.

**Symptom: you assumed that memory stores were local because they sit on the worker's disk.**
Memory stores reach Anthropic with a self-hosted sandbox, along with skills, tool results, and the conversation history. What stays on the worker is the sandbox's own files and processes. A cloud environment differs on that point: the sandbox's files and state reach Anthropic in addition to the other four items.